**Q: Is it fair to say Triple Whale sees its agents as useful for small teams with no analysts, and not only for big brands?**

A: Yes, that matches what the company says. In Anthropic's case study on Triple Whale's Claude-powered agents, Anthony DelPizzo, Director of Product Marketing at Triple Whale, said: "Our AI agents automatically identify trends and opportunities in the data that brands couldn't find manually." He went on: "This gives even small teams with limited resources the ability to make data-backed decisions that previously required teams of dedicated analytics specialists." The case study frames these as insights that would otherwise stay hidden because of resource constraints.